**Two teams, one laptop: whose account will my ant commands touch?**

*I contract for two teams that each gave me Claude API access, and I honestly can't remember which one I signed in to last with the `ant` CLI. Is there a "whoami" of some kind?*

The closest thing is this command:

```bash
ant auth status
```

It confirms the organization and the workspace that your `ant` login belongs to. Read the whole output, because it does a second job: if an environment variable is overriding your login, `ant auth status` prints a warning about it. That case matters for you, since signing in to the right team with `ant auth login` doesn't settle things while an environment variable is overriding that login.